**Q: Calling the API over raw HTTP, no SDK. Which beta header goes on which memory-related request?**

It depends on the resource you're calling in Claude Managed Agents:

| Request | Beta header |
| --- | --- |
| Memory store calls, such as creating or listing stores | `agent-memory-2026-07-22` |
| Attaching a store to a session | `managed-agents-2026-04-01` |

Attaching looks like a memory operation, but it's a session call, so it keeps the session header. Sending both headers everywhere to be safe backfires: a memory store request that carries `agent-memory-2026-07-22` and `managed-agents-2026-04-01` together comes back as a 400. Memory stores are in public beta. If you move to the SDK later, it sets `agent-memory-2026-07-22` automatically on `client.beta.memory_stores.*` calls.